**Plans and platforms for the unified Claude experience**

*Which plans get chat and Cowork in one conversation? Desktop only?*

It isn't limited to desktop. The unified Claude experience, which puts chat and Claude Cowork in a single conversation, is available on Pro, Max, and Ultra plans on web, desktop, and mobile. Team and Enterprise plans get it on one condition: **Chat and Cowork unified** has to be turned on. Being on an eligible plan doesn't prove that your own account has it yet, because accounts on the same plan can differ. Organizations that use zero data retention (ZDR) can't have the unified experience enabled.